Priya maintains a Model Context Protocol (MCP) server for her company's PDF tooling. She has a folder of instructions, a reference document and a script that teach an agent to use those tools, and she currently emails colleagues a zip file that drifts out of date.

Her folder fits the Agent Skills format, in which a skill is a directory with a `SKILL.md` at its root. The MCP Skills Extension, defined in SEP-2640 (created 2026-04-23, status Final), lets her server deliver it. Each file in the skill directory is exposed as its own MCP resource. Servers SHOULD use the `skill://` scheme, with URIs of the form `skill://<skill-path>/<file-path>`:

```
skill://pdf-processing/SKILL.md
skill://pdf-processing/references/FORMS.md
skill://pdf-processing/scripts/extract.py
```

Three files become three resources. The SEP is preserved as a record of the accepted design, so the current MCP specification holds the authoritative requirements.